**Is `BASH_MAX_TIMEOUT_MS` a hard ceiling on Claude Code commands? I figured nothing could exceed it.**

It isn't always the ceiling. `BASH_MAX_TIMEOUT_MS` is the longest timeout, in milliseconds, that the model can set for a foreground Bash or PowerShell tool command, with a default of 600000 (10 minutes). The effective ceiling, however, is whichever is larger: this variable or `BASH_DEFAULT_TIMEOUT_MS`, the default foreground timeout. If you set the default to 900000 and leave the maximum alone, the ceiling is 900000.

Background commands can be affected too. An effective ceiling longer than 2 hours also becomes the maximum time limit for background commands in unattended sessions. That background time limit requires Claude Code v2.1.285 or later.